**Q: I pass `user-profiles-2026-09-04` from C# when working with user profiles. Will that let me set policy attestations?**

That's the wrong beta value for it. As of version 13.18.0 of the Anthropic C# SDK, dated 2026-12-07, reading or writing `policy_attestations` on beta user profiles needed `platform-efs-attestation-2026-11-05`. Each attestation value was an object, and setting one to null withdrew it. The eligibility list methods attached that beta value automatically, so no extra step was needed for them.

Sending `user-profiles-2026-09-04`, or the earlier `user-profiles-2026-08-18`, made the API return that older user profile format, and the SDK's types in 13.18.0 do not describe it. Drop the old value and pass `platform-efs-attestation-2026-11-05` when you work with attestations.